**GoodMem plugin: MCP tool coverage**

The GoodMem plugin, a memory infrastructure plugin for AI agents in the Claude plugin marketplace, exposes 41 MCP (Model Context Protocol) tools. They are organized into 10 functional namespaces. Between them, the namespaces cover embedder management, memory spaces, semantic retrieval, registration of LLMs and rerankers, OCR (optical character recognition) and administration.